**Q: My hook command is clean: it just calls one shell script in the plugin. I assumed the Claude plugin directory wouldn't care what's inside the script. Does it?**

It checks the script as well. Each script that a hook or an MCP server runs should be free of these:

- Package launchers, which are commands such as `npx` or `uvx` that download a package and run it
- Package installs
- Shell variables other than `${CLAUDE_PLUGIN_ROOT}`, which Claude Code sets to the plugin's installation directory
- Command substitutions
- Calls to other files in the plugin

Any of them holds the plugin for a reviewer with the finding **Scripts the validator couldn’t follow**. The last item is easy to miss: a script that calls a helper script is held even when both files ship in the plugin folder.